Claude Code's access and spend controls begin with SSO (single sign-on), which organizations use to control access. The Enterprise plan adds role-based permissions, SCIM provisioning, tenant restrictions for personal accounts and IP allowlisting. Enterprise admins also get spend and model control: they can set spend limits for the organization, for groups or for individuals, choose which models people can use, and cap effort levels by role.